**Simplest curl call for Claude connector analytics**

*I just want to confirm that my key can pull connector usage before I build anything. What does a minimal request look like, and where does the key go?*

Send a GET to the beta Get Connector Usage endpoint and pass the API key as a Bearer token in the `Authorization` header:

```bash
curl https://api.anthropic.com/v1/organizations/analytics/connectors \
    -H 'anthropic-version: 2026-10-21' \
    -H "Authorization: Bearer $ANTHROPIC_API_KEY"
```

Here `$ANTHROPIC_API_KEY` is a shell variable holding your key, and the other header sets `anthropic-version` to `2026-10-21`. The key must carry the `read:analytics` scope, and the organization must be on a Claude Enterprise plan. A 200 response contains a `data` array of per-connector rows and a `next_page` cursor.